# Decision guide: batching and locating tracked changes in the docx skill

When Claude reviews a Word document under the redlining (tracked changes) workflow of the docx skill, an example in Anthropic's November 19, 2025 article on creating Skills, it has to decide how to group the edits and how to find each one in the XML.

**How big should a batch be?** Between 3 and 10 related changes. A batch is implemented in one script and tested before the next one starts. The skill says this size keeps debugging manageable, allows progress in increments and maintains efficiency.

**Which grouping should be used?** The skill suggests four:

| Grouping | Example from the skill |
|---|---|
| By section | "Batch 1: Section 2 amendments", "Batch 2: Section 5 updates" |
| By type | "Batch 1: Date corrections", "Batch 2: Party name changes" |
| By complexity | Simple text replacements first, complex structural changes afterward |
| Sequential, or by proximity | "Batch 1: Pages 1-3", "Batch 2: Pages 4-6" |

**How is a change located?** Four methods are recommended. A section or heading number works, such as "Section 3.2" or "Article IV". Paragraph identifiers work if the paragraphs are numbered. A grep pattern can be built from unique surrounding text. Document structure also serves, as in "first paragraph" or "signature block".

**Can line numbers be used?** It depends on which file they come from. Line numbers in the markdown copy of the document must not be used, because they don't map to the XML structure. Line numbers in `word/document.xml`, the file with the main contents, change after each script run. Claude is therefore told always to grep that file immediately before writing a script. The same search verifies the text and reveals how it is divided among `<w:r>` (text run) elements.